**Worked example: evidence for a COBOL to Java rewrite**

Suppose a team is moving an older COBOL system to Java with behavior held fixed. Anthropic's September 2026 code modernization guide calls this a transform, and it asks the team to define a certificate, the conditions that each change must meet.

*Choosing the baseline.* Parity for a transform is measured against the original codebase, just as for an uplift (a same-stack version bump). An uplift can build its certificate around the original test suite, but in a transform that suite rarely runs on the new stack. The team therefore relies mostly on replay of production traffic, differential testing between old and new, and a prod-parallel deployment.

*Picking conditions.* From the guide's list the team takes three. The COBOL and Java versions must give the same output for the same input, whether live, recorded, or Claude-generated. Persisted state and wire formats must round-trip between the versions. Changes must run in staging for an agreed period without regressions in error rates, latency, or alerts.

*Finding gaps.* The system turns out to have thin coverage, flaky tests, and little telemetry, which the guide says is common in older systems and part of what defining a certificate should identify. Because a strong certificate would be hard to support, the team follows the recommendation to use Claude to build the missing evidence. Options include a replay harness, a prod-parallel setup, and more tests.

*Requesting prerequisites.* The team asks for a dedicated remote host where Claude can reach the codebase and other relevant sources, the test capacity the certificate requires, and items that strengthen it, such as production telemetry and production data for replay. Dependent teams agree on how they will take part, and reviewer time is set aside.